**After the update, what next?**

An in-house attorney finishes reading a diligence brief that flags a problem in the target's supplier contract. She could write to the seller, raise it with leadership or dig further, and she would like the choices laid out.

The deal-team-summary skill, from the corporate-legal plugin in Anthropic's anthropics/claude-for-legal repository, tells Claude to end with a next-steps decision tree, a set of options defined in the `## Outputs` section of CLAUDE.md. It has five default branches:

1. Draft the X
2. Escalate
3. Get more facts
4. Watch and wait
5. Something else

The skill calls these "a starting point, not a lock-in" and tells Claude to customize the options to what it just produced. Claude presents the branches and does not choose among them. In the skill's words, "The tree is the output; the lawyer picks."